Jonas runs a small online bicycle-parts shop and keeps hitting his Claude usage limits by mid-afternoon. Last week he turned a setting all the way up for a tricky pricing analysis and left it there. Now even short product blurbs arrive slowly.

The setting in question is the effort level in the Claude app, which controls how much thinking Claude applies to a response. Higher effort produces more thorough responses, but they take longer and use more tokens, so usage limits arrive faster. That trade-off accounts for both the slow replies and the early limit. For blurbs and other routine work, Jonas can click the model name next to the send button, click "Effort" and choose a lower level. He can raise it again when the next hard analysis comes up, and each change applies from Claude's next response.